Every month a nonprofit's finance team writes explanations for dozens of small differences from plan, and the treasurer wants a principled cutoff for which ones deserve the effort.

According to the variance-analysis skill in Anthropic's finance plugin (repository anthropics/knowledge-work-plugins), materiality thresholds determine which variances require investigation and narrative explanation. The skill bases them on four factors:

1. **Financial statement materiality:** typically 1-5% of a key benchmark such as revenue, total assets or net income.
2. **Line item size:** larger line items warrant lower percentage thresholds.
3. **Volatility:** more volatile line items may need higher thresholds to avoid noise.
4. **Management attention:** "What level of variance would change a decision?"

Applying these, the treasurer would set a tighter percentage on the largest lines, consider a looser one for lines that swing from month to month, and ask leadership what size of miss would alter its choices.